For some categories of question, the correct response from a Claude for Legal skill is "I decline to compute." `CONTRIBUTING.md` in anthropics/claude-for-legal wants that response built into the skill as a hard gate, so the decline works as a scaffold rather than an escape hatch. A good gate has three traits: it is stated plainly, it cannot be overridden, and the skill owns it. The rule held up as the pattern is `legal-clinic`'s `/deadlines` do-not-compute rule.